**Q: How do I read and change my organization's compliance settings in Go?**

Use the beta `ComplianceSettings` resource in the Anthropic Go SDK. It has two methods that share one path, /v1/organizations/compliance_settings. `Get` reads the settings with a GET request and takes an `anthropic.BetaOrganizationComplianceSettingGetParams` value. `Update` changes them with a POST request and takes an `anthropic.BetaOrganizationComplianceSettingUpdateParams` value.

```go
current, err := client.Beta.Organization.ComplianceSettings.Get(ctx, query)
updated, err := client.Beta.Organization.ComplianceSettings.Update(ctx, params)
```

Here `query` and `params` are values of those two types. Both calls return `*anthropic.BetaComplianceSettings` and an error, so code that handles the result of a read can also handle the result of an update. Watch the spelling: the resource name is plural, `ComplianceSettings`, while the params types use the singular `ComplianceSetting`.